**Q: Router in Anthropic's small-business plugin, nothing connected in a category. What does it say?**

It names the category and the fallback, not a vendor to go and buy. The router is the part of the plugin that takes a plain-English request and picks the right skill. It prefers whatever the owner has connected, which its Step 5 rules already state. The connector neutrality rule in `shared/connector-neutrality.md` adds the behavior for the empty case. If a request needs a CRM and none is connected, for example, the router mentions a CRM as the category and gives the fallback, without directing the owner to purchase a particular product.